**I inherited this Claude Managed Agents definition from a colleague. What can the agent do, and when does it stop to ask?**

```json
{"name": "Ops Agent", "model": "claude-opus-5-6", "tools": [{"type": "agent_toolset_20260401", "default_config": {"permission_policy": {"type": "auto"}}, "configs": [{"name": "bash", "permission_policy": {"type": "always_ask"}}, {"name": "web_fetch", "enabled": false}, {"name": "web_search", "enabled": false}]}]}
```

The `default_config` puts the built-in toolset on the `auto` policy, and the `configs` entries override three tools. Every `bash` call waits for approval through a `user.tool_confirmation` event, because its policy is `always_ask`. Both web tools, `web_fetch` and `web_search`, are turned off.

The remaining built-in tools (`read`, `write`, `edit`, `glob` and `grep`) stay on `auto`, so the server evaluates each call and runs it, denies it, or pauses for your approval. A call that the server finds safe runs before any person sees it.